**Q: When several tool permission requests arrive at once in my Python agent, I can't tell which is which. My hooks have a similar problem: which agent made the call?**

The Claude Agent SDK for Python added identifying fields for both cases. For permission requests, version 0.1.52 exposed `tool_use_id` and `agent_id` in `ToolPermissionContext`, the context object that accompanies a permission request, so parallel requests could be distinguished.

Hooks got their fields earlier. Version 0.1.46 had added `agent_id` and `agent_type` to the tool-lifecycle hook inputs `PreToolUseHookInput`, `PostToolUseHookInput` and `PostToolUseFailureHookInput`. On version 0.1.52 or later you therefore have `agent_id` in both places: the permission context and those three hook inputs.